For a community choir's planning assistant, a volunteer developer must connect two services. The sheet-music library issued a fixed access token, while the shared calendar signs users in through OAuth. He assumes he will need separate plumbing for each.

Both fit the vaults in Claude Managed Agents (beta). A vault is a collection of credentials registered once and passed by ID in `vault_ids` when a session is created. Credentials for MCP (Model Context Protocol) servers come in two types, `static_bearer` and `mcp_oauth`. The sheet-music token goes in as a `static_bearer` credential, and the calendar login as an `mcp_oauth` credential.

Each one is matched to its server by URL, so its `mcp_server_url` must refer to the server declared in the agent's `mcp_servers`. A rejected credential or a failed OAuth token refresh appears in the session as an `mcp_authentication_failed_error`.